A developer moving a recipe-planning app to Claude Models on Google Cloud (Anthropic managed) has a hand-written HTTP layer and needs to know how each call proves who sent it. This offering is the Claude API, run by Anthropic and reached through a Google Cloud project.

Every request to it authenticates with a Google OAuth 2.0 access token. The token travels in an `Authorization: Bearer` header and has the scope `https://www.googleapis.com/auth/cloud-platform`. The `x-api-key` header used on the Claude API should be dropped.

On a machine with the gcloud CLI, this command prints a token from Application Default Credentials, Google's mechanism for finding credentials:

```bash
gcloud auth application-default print-access-token
```

The app places that output after `Bearer` in the header. These access tokens are short-lived, so the recipe app generates a new one when needed and does not store it.